# `config-guide` and `debug-plugins` compared

The claude-tag-troubleshoot plugin supports setup and debugging of @Claude, the agent that replies to an `@Claude` tag in a connected chat surface. It ships with two skills, `config-guide` and `debug-plugins`, plus a single command, `/claude-tag-troubleshoot:debug-plugins`. The two skills answer different kinds of question.

| | `config-guide` | `debug-plugins` |
|---|---|---|
| Kind of skill | Reference | Step-by-step in-container diagnostic |
| Subject | Agents, agent scopes, identity profiles, presets, connections, rules, GitHub repos, custom instructions | Mount directories, the launch command, startup logs |
| What it provides | The inheritance table and best practices, along with the reference material | Which configured plugins and skills loaded, which failed, and why |

`config-guide` describes how @Claude is configured. Someone who wants to understand identity profiles, presets or rules finds that material there. Inheritance belongs to the same subject: the plugin states that @Claude settings inherit from organization → workspace → channel, and `config-guide` is the skill that contains the inheritance table.

`debug-plugins` is concerned with what actually happened at load time. It gathers evidence inside the container by inspecting mount directories, checking the launch command and going through the startup logs, and it uses that evidence to separate the plugins and skills that loaded from those that failed and to explain the failures.

The plugin's one command is tied to the diagnostic skill, as its name shows: `/claude-tag-troubleshoot:debug-plugins` runs `debug-plugins`.